**`delete:compliance_user_data`: who needs it and when it's granted**

`delete:compliance_user_data` is a scope on a Compliance Access Key (`sk-ant-api01-...`), the credential a Claude Enterprise organization creates in claude.ai for the Compliance API. Delete chat, Delete file, Delete project document, and Delete project all require it, and each successful call to them is permanent. The scope is not included in `read:compliance_user_data`. It is granted separately, at the time the key is created.